**Which tools does the solstone connector expose to Claude? I'd like the exact names.**

The solstone connector, which lets Claude work from a user's journal on the solstone personal journal platform, provides 13 tools. Four have names beginning with get: `get_activity_sources`, `get_entity`, `get_transcript` and `get_week`. Another four begin with list: `list_activities`, `list_entities`, `list_facets` and `list_transcripts`. Two are named for memory, `recall_memory` and `save_memory`. The remaining three are `fetch`, `search` and `suggest_correction`. All 13 names appear on the connector's page in the Claude marketplace, at claude.com/marketplace/plugins/solstone.